**Q: OK, Claude Security found a real vulnerability. What happens if I press "Fix"? A coworker got a coding session and I've heard others just get text to copy.**

Both are expected, and the difference is whether Claude Code in the cloud is available. Clicking "Fix" on a finding opens Claude Code to fix that specific vulnerability. Without Claude Code in the cloud, you copy a prompt and take it into your own Claude Code instead.

Afterward, when the code that the finding points to changes, Claude re-checks the finding and marks it fixed once that check confirms the fix. Claude Security is in beta and available on Enterprise plans.